**Organizers for weighing, contrasting and combining in social studies**

When students must compare or synthesize, a T-chart or evidence synthesis matrix is the main support. A two-column perspective organizer serves tasks about multiple perspectives or point of view. Work on trade-offs and economic decision-making uses a cost-benefit or scarcity organizer. The three pairings are part of a table linking thinking types to primary scaffolds, found in `social_studies.md`, a reference file of the `k12-lesson-differentiation` skill in Anthropic's anthropics/k12-teacher-skills repository.